# Three tables compared: actuals, forward estimates and valuation in the model-update skill

The model-update skill in Anthropic's anthropics/financial-services repository gives Claude three table templates, one each for Steps 2, 3 and 4 of its workflow. All three set an earlier figure beside a newer one and show the difference, but they measure different things.

| | Step 2: Plug New Data | Step 3: Revise Forward Estimates | Step 4: Valuation Impact |
|---|---|---|---|
| Compares | Prior estimate with actual | Old estimate with new estimate | Prior value with updated value |
| Difference column | Delta | Change | Change |
| Rows | Revenue, gross margin, operating expenses, EBITDA, EPS and two key-metric placeholders | Revenue, EBITDA and EPS | DCF fair value, P/E, EV/EBITDA and price target |

The Step 2 table is used after an earnings release and is the only one with a notes column. Where segment detail applies, Claude also updates each segment's revenue and margin and notes mix shifts between segments.

In Step 3 the comparison is made twice, once for the current fiscal year and once for the next. A list of key assumption changes accompanies it. The revenue growth rate and the margin assumption are each written as old → new with a reason, and new items such as restructuring charges or one-time gains are listed.

Step 4 feeds the updated estimates into valuation. DCF stands for discounted cash flow, and NTM means next twelve months. The P/E row is computed as NTM EPS × target multiple, and the EV/EBITDA row as NTM EBITDA × target multiple.